**A call paused although `always_ask` was never set**

You may see a tool call waiting for approval on a tool that has no `always_ask` policy. In Claude Managed Agents (beta), one cause is that the server examined the call and could not reach a determination. The event then shows `"evaluated_permission": "ask"` with this `evaluation`:

```json
{"type": "auto", "evaluated_permission": {"type": "ask", "reason_code": "indeterminate"}}
```

Answer it with a `user.tool_confirmation`, as you would any paused call. The policy behind this pause is `auto`.